The `credentials` argument of `anthropic.Anthropic` in the Python SDK accepts a `WorkloadIdentityCredentials` object, which authenticates a Google Cloud workload to the Claude API by Workload Identity Federation (WIF). The object takes a function that returns a Google identity token for the audience `https://api.anthropic.com`, together with the federation rule, organization, service account and workspace IDs.

```python
import os
import anthropic
import google.auth.transport.requests
import google.oauth2.id_token
from anthropic import WorkloadIdentityCredentials


def fetch_google_identity_token() -> str:
    request = google.auth.transport.requests.Request()
    return google.oauth2.id_token.fetch_id_token(request, "https://api.anthropic.com")


client = anthropic.Anthropic(
    credentials=WorkloadIdentityCredentials(
        identity_token_provider=fetch_google_identity_token,
        federation_rule_id=os.environ["ANTHROPIC_FEDERATION_RULE_ID"],
        organization_id=os.environ["ANTHROPIC_ORGANIZATION_ID"],
        service_account_id=os.environ["ANTHROPIC_SERVICE_ACCOUNT_ID"],
        workspace_id=os.environ.get("ANTHROPIC_WORKSPACE_ID"),
    ),
)
```